# How to share a GitHub marketplace and a self-hosted git marketplace in Claude Code

This procedure gives everyone who opens a repository access to two plugin marketplaces without adding them individually. It uses the Claude Code setting `extraKnownMarketplaces`, which has no value by default and causes Claude Code to register any listed marketplace it doesn't yet know. The same key in managed settings reaches everyone those settings cover.

**1. Choose a name for each marketplace.** The names become the keys of the object, here `acme-tools` and `security-plugins`.

**2. Give each name a `source` object.** The word appears twice: the outer `source` is an object, and the inner `source` is a string naming the type. A `github` source takes `repo`, and a `git` source takes `url`.

```json
{
  "extraKnownMarketplaces": {
    "acme-tools": {
      "source": {
        "source": "github",
        "repo": "acme-corp/claude-plugins"
      }
    },
    "security-plugins": {
      "source": {
        "source": "git",
        "url": "https://git.example.com/security/plugins.git"
      }
    }
  }
}
```

The `git` type is not tied to one provider. Any git hosting service works, self-hosted GitLab and Bitbucket included.

**3. Decide on updates.** Besides `source`, an entry may carry the optional Boolean `autoUpdate`. Writing `"autoUpdate": true` next to the outer `source` puts the marketplace and its installed plugins into background auto-update. Both marketplaces above are third-party, so they default to `false` when the field is left out. The default is `true` for `claude-plugins-official` and most other official Anthropic marketplaces.

**4. Save the JSON in `.claude/settings.json`.** Each teammate has to accept the workspace trust dialog for the folder before Claude Code honors entries from that file.